Readers who want a prose overview of a multi-round hillclimb eval on Claude Platform get one written by the model rather than by hand. Each round ends with that overview being rewritten, so the text seen mid-run is a working version, and its finalized form is a summary in 4 parts. This markdown executive summary is stored in `state.json` as the optional string `summary.narrative`.